The must-match list for fallback credit, a Claude Platform beta in which a retry redeems the token from a refusal, has ten entries: `system`, `messages`, `tools`, `tool_choice`, `thinking`, `cache_control`, `output_config`, `mcp_servers`, `context_management` and `container`. Each needs the value it had on the refused request. Limited exceptions exist for `thinking`, `output_config.effort` and `output_config.task_budget`. The comparison runs on parsed requests, which makes JSON key order and whitespace irrelevant.